**Q: I rewrote the SDK-facing imports to `httpx2`, so I'm finished, right? My tests mock Claude calls with `pytest-httpx`.**

Not yet. `pytest-httpx` works by patching `httpx`, but the HTTP layer of the `anthropic` Python SDK 1.x is `httpx2`, a separate package forked from `httpx`. Tools that patch `httpx` need to be covered by the alias call:

```python
import httpx2
httpx2.alias_httpx()
```

The call goes at the top of an entry point, so check that your test runs are covered by it as well as the application. The same requirement applies to the other mocking and recording libraries, `respx` and `vcrpy`, and to instrumentation from OpenTelemetry and Sentry. List which of these your project uses as part of the move to 1.x, then run the test suite afterwards.